**Registering an S3 bucket with the Claude API**

To have Anthropic write inference data to an Amazon S3 bucket that your organization owns, first register the bucket. The body's `provider_config` takes `"type": "aws"`, the 12-digit `account_id`, the `bucket_name` without `s3://` and the `region`; `user_profile_id` is optional and permanent once set.

```bash
curl https://api.anthropic.com/v1/organizations/external_storage \
  -H 'Content-Type: application/json' \
  -H 'anthropic-version: 2026-10-21' \
  -H 'anthropic-beta: efs-2026-10-01' \
  -H "Authorization: Bearer $ANTHROPIC_API_KEY" \
  -d '{"provider_config": {"account_id": "111122223333", "bucket_name": "acme-safety-retention", "region": "us-east-1", "type": "aws"}, "user_profile_id": "uprof_01SDCCSbTxrXDpWc1phhtcfK"}'
```

The bucket is saved as `pending_configuration` and verified when activated. This request is the Claude API's beta Create External Storage call.